# How to get Safety Cases API access on Claude Platform

The Safety Cases API (beta, part of the Compliance API) lets your tools list, read, and answer the Safety Cases that Anthropic sends your organization. These steps apply to Claude Platform, where the credential is a Console Admin API key.

1. **Turn on the Compliance API** if it is off.
2. **Have an organization admin create a Console Admin API key.** You won't pick any scopes. Timing matters: the key gains access only when it is created while the Safety Cases API is available to your organization. A key that already existed never picks up access later, and keys from a test organization don't receive it.
3. **Know what the key received.** It automatically holds `read:compliance_review_cases`, for listing and reading Safety Cases and Safety Notices, and `write:compliance_review_cases`, for responding to a case.
4. **Test it.** Set `ANTHROPIC_ADMIN_KEY` to the key and list cases. With the Python SDK:

```python
import os
import anthropic

client = anthropic.Anthropic(api_key=os.environ["ANTHROPIC_ADMIN_KEY"])

for case in client.beta.compliance.review.cases.list(limit=100):
    print(case.id, case.status.type)
```

   If the list request returns 200, the key can list Safety Cases, even when the loop prints nothing.

5. **Clean up.** Every Console Admin API key created while the API is available gets this access, and each can still do everything else such a key does, including managing workspaces. Restrict who may create and hold them, and delete the ones you don't need.